**Where do I put the instructions telling tool-result clearing what's important to preserve? I did that for compaction.**

There is nowhere to put them. Unlike compaction and the memory tool, tool-result clearing in the Claude API has no prompt to tune. The `clear_tool_uses_20250919` edit (beta `context-management-2025-06-27`) is a mechanical edit to the message list, and all of its settings are numbers or lists:

- `trigger`: the input-token count past which clearing can fire.
- `keep`: how many of the most recent tool uses retain their results.
- `clear_at_least`: the minimum number of tokens cleared per firing.
- `exclude_tools`: a list of tools exempt from clearing.

If one tool's output has to stay in context, exempt that tool through `exclude_tools`. This is useful when the memory tool is active in the same run.